Working out who is speaking in a Zoom meeting is a job for per-participant audio, according to the meeting-bots guide of the Zoom plugin in the anthropics/knowledge-work-plugins repository. A bot built on the Zoom Meeting SDK can receive one participant's audio as an `AudioRawData` pointer together with a `uint32_t` value called `node_id`. The guide hands that pair to an object it calls `speakerIdentifier`. The pair arrives through the callback `onOneWayAudioRawDataReceived`.

```cpp
void onOneWayAudioRawDataReceived(AudioRawData* data, uint32_t node_id) override {
    // Individual participant audio - useful for speaker identification
    speakerIdentifier.process(node_id, data);
}
```